An agent finishes its task and pushes to `agent/fix-tests`. Is the work safe? In self-hosted Claude Managed Agents, the dependable answer comes from the Git host, where you check that the branch holds the changes. The server's log can mislead you on this point. Even when the host rejected the push, the `git push ref` line may report an `outcome` of `ok`.